The Skills API attaches a skill to the agent itself in Claude Managed Agents (beta), using this field on the agent:

```python
skills=[{"type": "custom", "skill_id": ...}]
```

Choose it over repository skills, which are discovered from `.claude/skills/` in a mounted GitHub repository, in three situations: the skill is an organization-wide asset that spans repositories, it needs its own versioning independent of any codebase, or it has to be available in sessions that mount no repository at all.